During a design review, a quality manager points at a deflection figure in a comparison table and asks where it came from. Nobody can say. The trade-study-report skill in the Claude for Manufacturing plugin is written to prevent that, holding that "A score with no citation is an assertion." It requires a source for every cell. A score taken from the variant manifest of the `design-space-explore` skill cites the variant ID and the `properties` or `analysis_results` field it came from. A score taken from a simulation report or from test data cites the document and the specific result within it, the same discipline the plugin's other skills apply to a derived number. With those citations, the quality manager can open the named variant field or report and find the exact figure.